**FAQ: duplicate and refused bucket registrations in EFS customer-owned storage**

These answers apply to registering an Amazon S3 bucket through the Admin API for customer-owned storage, part of the Enterprise Frontier Safeguards (EFS) beta. A registration produces an External Storage, Anthropic's record of the bucket.

*My script ran twice and the second registration failed. Is something broken?*
Probably not. Anthropic turns down a second registration of a bucket that is already registered.

*I didn't save the ID from the first run. Can I register again to get a new one?*
No, a repeat for the same bucket is refused. List your records instead and pick out the existing one:

```
GET /v1/organizations/external_storage
```

*What does the ID look like, and why does it matter?*
It starts with `estrg_`, as in `estrg_01SDCCSbTxrXDpWc1phhtcfK`. Later setup steps use it, so keep the `id` from the registration response.

*Where does the SDK put the reason for a refusal?*
In the Python, TypeScript, C#, Go, Java, PHP and Ruby SDKs, the failed call raises or returns an error whose text includes the entire response body. Find `error.details.error_code` in it. Rust is the exception: call `error_code()` on the API error.

*The code is `organization_not_eligible`. What does that tell me?*
Customer-owned storage isn't available to your organization.

*The response tells me to contact my Anthropic account team. Why?*
Your organization is able to make these requests, but Anthropic hasn't approved it to use customer-owned storage.

*Are those the only ways a registration can fail?*
They are examples rather than a complete list, so read the error code of any refusal instead of assuming one of the three.